**What kinds of requests set off the `k12-check-for-understanding` skill? Do I have to say "check for understanding" exactly?**

The exact phrase isn't required. According to its description in the anthropics/k12-teacher-skills repository, the skill triggers on requests to create, write, generate or design a check for understanding, formative check, quick check or exit ticket for a math concept or standard. It also triggers on implicit signals, such as a teacher saying "I need to see who got it before I move on." The description adds an instruction about timing: the skill should be loaded before any clarifying question about grade, standard or topic is asked.